**I counted pages, I'm comfortably inside the limit for Claude PDF requests, so a failure must be a bug on the API side, right?**

Not necessarily. The page limit is a ceiling, and a request can run into trouble earlier. A dense PDF, one with many small-font pages, complex tables, or heavy graphics, can fill the context window before the page count matters. Large PDFs can also fail short of the page limit, and that holds even when the file was uploaded through the Files API and referenced by `file_id`.

Try splitting the document into sections and sending them in separate requests. For a large file, downsampling its embedded images can help too, since Claude processes every page as an image.